**Q: I've used `:master` scopes for other Zoom Rooms calls, so I figure the calendar service endpoints offer them too. True?**

Not according to the granular OAuth scopes reference in the partner-built Zoom plugin from Anthropic's knowledge-work-plugins repository. It lists every Zoom Rooms Calendar endpoint with an `:admin` scope only. For calendar services there are three endpoints. List calendar services uses `zoom_rooms:read:list_calendar_services:admin`. Start calendar service sync process uses `zoom_rooms:update:calendar_service:admin`. Delete a calendar service uses `zoom_rooms:delete:calendar_service:admin`. Starting a sync is classed under the `update` action, and only the list endpoint uses the plural resource name `list_calendar_services`.